**Troubleshooting: Prompt Caching Is Not Making Claude API Requests Faster or Cheaper**

**Symptom.** Prompt caching, the Claude API feature that reuses processing work from earlier requests, is enabled, but response times and costs look unchanged. Requests that use cached content should execute more quickly, and their cached portions should cost less.

**Check 1: You measured only the first request.**
The initial request writes to the cache, and follow-up requests read from it. A test that sends a single request never reads cached content. Send the same content again and measure the follow-up.

**Check 2: The content does not repeat.**
Caching is only beneficial when you send the same content repeatedly. If each request contains a different document, there is no earlier work to reuse.

**Check 3: Requests are too far apart.**
Cached content lives for 5 minutes by default. Every reuse refreshes that timer at no extra cost, so steady traffic keeps the content in the cache. A gap of more than 5 minutes lets it expire. If users typically pause for 15 or 30 minutes between requests, consider the optional 1-hour lifetime. That option carries a higher cache-write price, so weigh the extra charge against the reads you expect to gain.

**Check 4: The content repeats, but rarely.**
Prompt caching is most effective when the same content shows up extremely frequently in your requests. A document that is sent once in the morning and once in the evening outlasts both the 5-minute and the 1-hour lifetimes, so the second request cannot read what the first one wrote.